**Speaker notes: a five-minute tour of the ClaudeForFoundationModels repository**

*Minute one.* Open `github.com/anthropics/ClaudeForFoundationModels` and tell the room that this Swift package lets Apple's Foundation Models framework use Claude as a server-side model. Mention its beta status early: it is built on an API from the OS 27 betas, and APIs might change.

*Minute two.* Set expectations about size. The public surface consists of the Foundation Models provider conformance and the types that configure it or report on it. Name five examples: `ClaudeLanguageModel`, `ClaudeModel`, `AuthMode`, `ClaudeServerTool` and `ClaudeServerToolActivity`. Someone will ask whether this replaces a Messages API client. It does not, since the package isn't a general-purpose client, and the Client SDKs are the route to direct Messages API access in other languages.

*Minute three.* Spend a moment on `ClaudeLanguageModel`, where an integration begins. Beyond `name` and `auth`, its initializer accepts `baseURL`, `timeout` and `serverTools`. The default `baseURL` is `https://api.anthropic.com`.

*Minute four.* Switch to the terminal and run the `Examples/ClaudeExample` target. It is a complete command-line program that streams a chat turn, so the audience watches the text arrive. Present from a macOS 27 machine, because the example requires that host.

*Minute five.* Run the example again with `--search`. The flag enables web search for that turn, and the search is a server-side tool. Point back to `serverTools` and `ClaudeServerTool` from the earlier minutes so that listeners know which names to look up afterward.